**Q: Someone told me the JupiterOne connector has tools for checking on integrations from Claude. True?**

It's true. Reviewing integration ingestion status is one of the capabilities named in the JupiterOne connector's Claude marketplace listing, and the connector provides five integration tools: `get-integration-definitions`, `get-integration-instances`, `get-integration-events`, `get-integration-job` and `get-integration-jobs`. The last two are separate tools whose names differ only by the final "s". All five names begin with `get-integration-`. JupiterOne is described in the listing as an agentic risk management platform, and the connector lets you work with its graph of cloud resources, identities, devices and vulnerabilities in natural language.